`@Claude !restart` is the Claude Tag command that replaces a Slack thread's working session on demand. Claude archives the current session right away and starts a fresh one that rereads the thread. It is one of three cases in which a thread gets a new session. In the second, the session gets stuck and fails, and its replacement starts when the next message arrives in the thread. In the third, the session is deleted, for example by a retention policy or through the Compliance API, and a new one starts when someone mentions Claude in the thread.